An organizer may want a blank bracket to complete by hand, or may want one that already shows byes, times, courts and the results recorded up to that point. According to its listing in the Claude marketplace, both versions are available from the Tournament Bracket Maker plugin, which makes a tournament bracket to print from the teams or players given to Claude.